Ending the session you are using right now is possible from any page of the Account portal, the personal area of the Claude for Government web portal. Whether you are asked for credentials the next time you sign in is decided by your agency's single sign-on setup. The control is the **Sign out** button, found with your email address in the page footer.